**Code review: reconnect logic for a Claude Managed Agents client with async tools**

*The client answers tool calls for a session that uses async tools, a beta feature behind the `managed-agents-2026-04-01` header. The change adds recovery after a dropped connection.*

**1. The handler answers only the calls listed in the latest idle event.** This misses work. With async tools, a call can be waiting on us while its thread is `running`, and the idle event might not mention it. The calls in the history can't be skipped.

**2. The handler resumes from the last event it saw.** Please list the threads and read each thread's events from the start. An event can become readable later than the one that follows it, so a saved position can sit past an event that we never read.

**3. Every unanswered custom tool call gets executed.** Compare them with our record of the calls that we started, and never start a recorded call a second time. If the work is still in progress, send the result once we have it. If it was lost, for example in a process crash, send an error result saying that the outcome is unknown.

**4. Custom tool calls showing `ask` are always confirmed again.** The `evaluated_permission` field keeps the value `ask` on a custom tool call that we already allowed. For those calls, run the tool and return a `user.custom_tool_result`, with no second confirmation.

Items 1 and 2 can leave a call unanswered, and item 3 can run an operation twice.